To see which accounts rank highest in a territory, an account executive in Anthropic's mid-market segment clicks that territory's slice of a pie chart. The ranked list comes with a rationale for each scoring dimension, and a hover over any account brings up potential use cases and comparable case studies to use in prospecting. Travis Bryant, who calls the result "a working sales tool", had this interactive dashboard built from his 4,000-account scores by Claude Cowork.